**Claude at Canva, compared by role**

Anthropic's customer story about Canva, the design and collaboration platform, describes how different groups of employees use Claude for Work. The table compares them.

| Group at Canva | What they do with Claude |
|---|---|
| Designers | They simulate and iterate user testing of Canva templates, and Claude populates the templates with content from screenshots. |
| Teams building components | They create interactive components that can be tested with real users, without developer resources. |
| Product managers | They develop prototypes of new features and explain concepts visually to engineers or designers. |
| Engineers | They write and optimize code. |

Two of these uses involve testing, and they differ in who does it: the designers' template testing is simulated, while the interactive components go in front of real users.

Product managers and designers share one practice. Both use Claude's Projects feature to maintain context about product design styles, principles and philosophies. The results are reusable workspaces and design knowledge repositories that keep outputs consistent. Samantha Garrett, who heads Canva's internal AI Solutions team, said, "It's enabling people from non-design backgrounds to express concepts in a completely new way."

Feedback came from more than one role. Garrett relayed a product manager's comment: "Claude has allowed me to create prototypes I wouldn't have attempted otherwise, giving me a visual way to communicate my ideas to the team." Engineers, according to the story, offered "overwhelming feedback about Claude's excellent capabilities" with code.